When Claude needs to search the web or read a page that has been linked, one feature provides both abilities, and the results that a search returns count toward usage. Anthropic noted this usage effect in its Claude changelog entry of December 16, 2026, addressed to IT and admins on Enterprise accounts. The feature is named web search.